**My code grabs the first `tool_use` block from each Claude response, since I thought there's only ever one. Is that safe with the bash tool?**

It isn't. With the bash tool (`bash_20250124`) on the Claude API, Claude can return several `tool_use` blocks in a single response, each one a command request. Collect all of them, run them in the order they appear, and use the same bash session for every one.

For instance, a response might contain `{"command": "mkdir out"}` followed by `{"command": "cd out"}`. The second depends on the first, so order and a shared session both matter.

Once they have all run, return every `tool_result` block together in one `user` message, rather than sending a separate message per command.